"Further restrictions" is the label that section 7 of the GNU GPL v3.0 gives, within the meaning of section 10, to all non-permissive additional terms other than the six kinds it lists in items (a) to (f). A recipient may remove such a term when the Program, or any part of it, contains a notice that it is governed by the License along with that term. Material governed by a license document that contains a further restriction but permits relicensing or conveying under the GPL may be added to a covered work, provided the restriction does not survive such relicensing or conveying.